Mei is planning two products for an events company: a web app where organizers approve access to Zoom, and a companion for a meeting-room device. She wants to know whether both can stay connected through a long day without asking anyone to approve again.

She has chosen User OAuth for the first and Device Flow for the second, and the oauth skill of the partner-built Zoom plugin in Anthropic's knowledge-work-plugins repository treats them alike. According to the skill, each issues an access token, which authenticates API requests and lasts 1 hour, plus a refresh token that commonly lasts about 90 days. That figure varies by flow, account and app configuration and should be treated as changeable. The strategy for both flows is to use the refresh token to get a new access token. Mei must also save the new refresh token that each refresh returns, because the old one becomes invalid.